**`403 Forbidden` that never reaches the gateway container**

If requests to Claude apps gateway on Cloud Run come back as `403 Forbidden` without ever arriving at the container, Cloud Run is rejecting them itself. The gateway authenticates users through OIDC only after a request gets inside, so the platform has to let unauthenticated traffic through first. Redeploy using `--no-invoker-iam-check`, or use `--allow-unauthenticated` to give `allUsers` the `run.invoker` role. Whichever you pick, retain the `--ingress` setting so that only the corporate network can reach the service. The underlying cause is a still-enabled invoker IAM check.